A new endpoint administrator at a publishing house, Lena, has been asking colleagues to forward whichever Mac installer of Claude Desktop they last used. She wants one dependable address to fetch it from for the company's third-party (3P) deployment.

The download link for the Claude Desktop macOS installer package, the `.pkg`, is:

```
https://claude.ai/api/desktop/darwin/universal/pkg/latest/redirect
```

It serves the newest version whose rollout has completed. Because of that condition, Lena shouldn't assume the link's version is at least as new as the app on a given Mac. She needs to check before installing over an existing copy, since macOS leaves a newer app unchanged and still reports success. If her goal is automatic updates without an administrator prompt for standard accounts, the version also has to be 7.37095.0 or later.